A frontend engineer reading a design notices that the issue forms have nothing to click after making an edit, and wonders how changes are kept. In the Canopy build plan, found at `prompts/canopy/BUILD_PLAN.md` in Anthropic's archived riv2025-long-horizon-coding-agent-demo repository, this is deliberate. Saving is automatic and there is no save button, because mutations, the operations that change data, fire API calls themselves.

All of Canopy's data is stored in Amazon DynamoDB and reached through an AWS Lambda API. On the browser side, React Query handles caching, optimistic updates (showing a change before the server confirms it) and background refetching. When the engineer implements a priority change, the edit triggers a mutation, the mutation calls the Lambda API, and the value is written to DynamoDB. Export and import of a JSON backup also go through the API.